# Worked example: one afternoon of Claude Code notifications

A developer on macOS adds this hook to `~/.claude/settings.json`. A hook is a shell command that Claude Code runs on an event, here `Notification`, and the empty `matcher` makes it run for every notification type.

```json
{
  "hooks": {
    "Notification": [
      {
        "matcher": "",
        "hooks": [
          {
            "type": "command",
            "command": "osascript -e 'display notification \"Claude Code needs your attention\" with title \"Claude Code\"'"
          }
        ]
      }
    ]
  }
}
```

Claude finishes a response in her terminal session while she reads email. About 60 seconds later, with nothing typed, `idle_prompt` fires. The same type applies to background sessions.

Later an MCP server asks her to open a browser URL, a request called a URL-mode elicitation. After about six seconds without typing, `elicitation_url_dialog` fires. When the server reports that this elicitation is complete, the type is `elicitation_complete`. Had the server opened a form, the first alert would have been `elicitation_dialog`, with the same delay. An elicitation response sent back to a server fires `elicitation_response`.

A mod she uses then calls `$.ui.notify`, which fires `plugin_notification`. The mod set no title, so the hook's `title` is the mod's name.

Near the end of the day, a claude.ai usage limit pauses her task. She adds usage credits in Claude Code during the wait, usage becomes available, and Claude Code continues before the reset and fires `quota_auto_resume_fired`. Upgrading her plan or switching models could also have ended the wait early, subject to a model-setting exception, and otherwise the task would have continued at the reset. This matcher requires Claude Code v2.1.234 or later.

To keep only one of these alerts, she replaces the empty string with that type's name, such as `idle_prompt`.